A customer support platform routes simple tickets to `claude-haiku-5-5` and difficult ones to `claude-opus-5-5`. Several large clients already pay Anthropic directly and want this usage charged to their own accounts. The developer worries that only one of the two models allows it, which would force a redesign of the routing.

Linked billing fits, and the model choice is no obstacle. It is a feature of Claude Platform OAuth: a customer links their Claude organization to the app once, and the app then chooses on each request who pays. Linked billing is in beta on every model. On the Claude API, the Messages API supports it with Beta status for all models, so both ticket routes qualify.

Beta status still matters for planning. Endpoints, parameters, and behavior can change during the beta, and requests that send `billing_policy` need the `user-profiles-billing-2026-10-01` beta header.